**Recipe: a guarded loop for the streaming tool runner in the Claude TypeScript SDK**

**Goal.** Run the beta tool runner with `stream: true` so that unparseable tool input is retried and unsafe turns end the loop. Here `tools` and `messages` are defined elsewhere.

```typescript
class TruncatedToolInput extends Error {}

let runner = client.beta.messages.toolRunner({
  model: "claude-opus-5-6",
  max_tokens: 64000,
  tools,
  messages,
  stream: true,
});

for (let attempt = 0; ; attempt++) {
  try {
    for await (const messageStream of runner) {
      const message = await messageStream.finalMessage();
      attempt = 0;
      const hasToolUse = message.content.some((b) => b.type === "tool_use");
      if (message.stop_reason === "refusal") break;
      if (hasToolUse && message.stop_reason === "end_turn") break;
      if (hasToolUse && message.stop_reason !== "tool_use" && message.stop_reason !== "pause_turn") {
        throw new TruncatedToolInput(`tool input cut off by ${message.stop_reason}`);
      }
      if ((message.stop_reason as string) === "schema_enforcement_failed") {
        throw new TruncatedToolInput("output never matched the schema");
      }
    }
    break;
  } catch (err) {
    if (err instanceof Anthropic.APIError || err instanceof TruncatedToolInput || attempt >= 2) {
      throw err;
    }
    runner = client.beta.messages.toolRunner({ ...runner.params });
  }
}
```

**Step 1: wrap the loop.** Tool-input JSON that cannot be parsed makes `for await` reject. Answering with an `is_error` result is impossible, because the unfinished `tool_use` block left no `tool_use_id` to reply to.

**Step 2: sort the errors.** API errors are rethrown. Other failures lead to a re-issued turn on a fresh runner built from `runner.params`, since a consumed runner cannot be iterated again.

**Step 3: limit retries.** The counter resets after each completed turn, so the cap applies to consecutive failures.

**Step 4: inspect `stop_reason`.** This field says why a turn ended. A turn with a tool call proceeds only on `tool_use` or `pause_turn`, because truncated input can pass schema validation. Both `refusal` and `schema_enforcement_failed` end the loop.